**Who wrote "[system prompt content not shown]" at the top of my Compliance API transcript? The user or Claude?**

Neither. The local session messages endpoint generated it as a stand-in for the request's system prompt, which is never returned. Such records have `provenance.type` set to `synthetic_marker`, and since no model produced them, `model` is `null`:

```json
{
  "role": "user",
  "model": null,
  "provenance": {"type": "synthetic_marker"},
  "content": [
    {"type": "text", "text": "[system prompt content not shown]", "truncated": true}
  ]
}
```

This abridged example has `role` of `user`, so check `provenance` before attributing text to a person. The endpoint inserts another marker wherever the client rewrote or compacted its conversation history mid-session.